**Reading an `invalid_request_error` from Claude's API**

The type `invalid_request_error` normally travels with HTTP 400 and points to a flaw in how a Claude API request is formatted or in what it contains. The pairing with 400 is not exclusive. The API might also attach this type to other 4XX status codes that have no dedicated error type, so code that branches on the type should read the status as well. A 400 can also come from a spend limit you set, so check the message before assuming the request itself is faulty.